**`/plugin install` with `--marketplace` in a Claude Code session**

```text
/plugin install deploy-helper --marketplace your-org/plugins
```

Run inside a Claude Code session, this command does two jobs in one step: it adds the plugin marketplace whose source is `your-org/plugins` and installs the plugin `deploy-helper` from it. A marketplace is a catalog of plugins. The in-session form needs Claude Code v2.1.275 or later. One limit applies when the command runs in a session: the value passed as the source can't contain spaces.